Anthropic's synthesize-research skill, found in the product-management plugin, treats disagreement between quantitative and qualitative research as "signal, not error." It gives Claude three checks to run. The first asks whether different populations were measured. The second asks whether stated preferences, as captured in a survey, differ from actual behavior, as captured in analytics. The third asks whether the quantitative question captured what it was meant to capture. Claude is then to report the disagreement honestly and investigate further rather than choose one side.